The office manager at a veterinary clinic scanned a cabinet of equipment manuals and supplier price lists into a Claude project. The scanner named them scan001.pdf, scan002.pdf and so on, and "final_v2_new.pdf" sits among them. The project is now large enough that Claude searches the files rather than loading them all, and she wants it to find the right one.

That search is retrieval augmented generation (RAG) for projects, available on Pro, Max, Ultra, Team, and Enterprise plans. In a RAG-enabled project, clear and descriptive filenames help Claude understand and retrieve the right information more effectively. Before uploading, she should give each file a name that says what it contains, such as "autoclave-maintenance-manual.pdf" or "pet-food-supplier-price-list.pdf". For the scans already in the project, she can remove them and upload renamed copies, because content can be added and removed at any time.